An office administrator at an architecture firm gets a question from a colleague: a friend saw a summary of their month with Claude, so why does nothing like it show up on the firm's Team plan account?

That summary is Claude's monthly recap, and it isn't available on Team or Enterprise plans. It is offered on Free, Pro, Max, and Ultra plans, on the web, Claude Desktop, and Claude for iOS and Android, in all regions where Claude is offered. Location is therefore not the cause.

If the colleague also has a personal account on one of the four eligible plans and still sees no recap, two conditions are worth checking. The recap only appears when memory is turned on. The feature is also rolling out gradually, so some users don't see it yet and should check back later.